**Briefing: the Code with Claude session "Ship your first Managed Agent"**

"Ship your first Managed Agent" is a hands-on session at Code with Claude, listed on claude.com. Its subject is Anthropic's Managed Agents platform, and its project is a single agent: an incident investigator, meaning an agent whose job is to look into incidents. Participants build this agent and ship it in working form.

**Scope of the build.** The whole incident-investigator agent fits in six functions. According to the session description, those six functions together cover the following work:

- defining an Agent
- defining an Environment
- defining a Session
- streaming events
- wiring up custom tools

Agent, Environment and Session are written with capital letters in the description, and they are the three things a participant defines on Managed Agents. The capitalized Session is part of the build and is distinct from the Code with Claude session itself.

**Stated outcomes.** The description promises participants three things by the end. The first is a running agent, the incident investigator they have built. The second is the mental model for the server-side loop of Managed Agents. The third is a roadmap to production features, for which the description gives three examples: subagents, vaults and memory. These features are named as part of the roadmap, while the six-function build is described in terms of the three definitions, event streaming and custom tools.